# Design note: a live thinking panel for a Claude API chat interface

The panel shows activity while Claude reasons. Its input is the `thinking_delta` events in the response stream, and the thinking `display` setting determines their contents.

| `display` | What the panel receives |
| --- | --- |
| `"summarized"` | Summary text |
| `"omitted"` | An empty string, in one event or more |
| `"updates"` | Text for progress update blocks, an empty string for reasoning blocks |
| `"titles"` | A single thinking title per event that has text |

**Labeling.** Under `"summarized"`, the panel should be labeled as a summary. The text preserves the key ideas but isn't the raw thinking. Another model writes it, and the thinking model never sees it. The panel's length is no measure of usage either, because output tokens are counted on the full thinking.

**Timing.** Whether a summary appears during the thinking or only once the reasoning finishes depends on the model. Claude Opus 5.6 and Claude Sonnet 5.6 deliver each block's summary after that block's reasoning ends, so the panel needs a waiting state, or it can request thinking titles to show what Claude is working on.

**Layout.** Summaries from Claude Opus 4.6, Claude Sonnet 4.6, Claude Opus 4.5 and Claude Haiku 4.5 give more detail in their opening lines than in the remainder, so a collapsed preview of the top lines overstates the detail further down.

**Rendering.** Chunk sizes are uneven, with large pieces mixed among small ones, since the stream handles content in batches. The panel must not hide a block upon seeing an empty `thinking_delta`, because the same block may carry text in other events.